A sticky note on Hannah's monitor lists the exact names of the Claude Code add-ons she uses for data analysis, because she kept misspelling them when typing management commands. She also forgets which words are allowed after the command itself.

The note became unnecessary with Claude Code 2.1.157, released May 29, 2026, which added autocomplete for the arguments of the `/plugin` command. The suggestions covered three kinds of argument: the subcommands of `/plugin`, the names of plugins already installed, and plugins from known marketplaces, the catalogs that plugins are installed from.

For Hannah, this meant starting to type after `/plugin` in a Claude Code session and taking the completion offered, whether she needed a subcommand, a plugin on her machine, or one listed in a marketplace that Claude Code already knew about.